**Q: I remember cloud-provider versions of Claude features often being listed with a shorter model list. Is the Managed Agents listing trimmed on AWS or Google Cloud?**

The listing isn't trimmed. The Managed Agents API, which is what provides cloud sandboxes for agent sessions, has one support entry shared by three platforms: the Claude API, Claude Platform on AWS and Claude Models on Google Cloud (Anthropic managed). On each, the status is beta and the models are given as all models. No platform among the three is marked ahead of or behind the others in status, and none has a reduced model set in the listing. Since Claude Managed Agents is in beta, requests that use cloud environments require the beta header `managed-agents-2026-04-01`.